A university lab technician with a red-teaming hobby wants to start hunting for weaknesses in Anthropic's biological safeguards, but she has never used a bounty platform and is unsure whether she missed an enrollment date. Entry to Anthropic's Model Safety Bug Bounty Program is by application, and Anthropic reviews applications on a rolling basis. The Program is run through HackerOne, and an accepted applicant receives the invite via HackerOne. Because she has no HackerOne account yet, she should create one before applying, so that Anthropic can invite her directly on the platform. Joining also requires signing a non-disclosure agreement. The order for her is to set up the HackerOne account, submit the application, and then watch for the invite.